Data residency requirements, which are rules about where data may be handled, are the reason Anthropic gives for offering a US data zone for Claude inference. The US data zone is among the options a customer has when picking the location in which inference is processed, a choice provided by the hosted on Azure version of Claude in Microsoft Foundry.